A designer using her studio's desktop agent clicks "Allow" over and over. Whenever a packaged workflow needs one of its own helper scripts or reference files, another confirmation box appears. She reports it to Kofi, who maintains the agent.

The cause is the agent's permission system, which gates file access, combined with Agent Skills that bundle resources beyond their `SKILL.md` instruction file. Without an exception, every reference to a bundled script or reference file results in a permission dialog and breaks the flow.

The fix is permission allowlisting. An agent whose permission system gates file access should allowlist skill directories, so the model can read bundled resources without triggering user confirmation prompts. Kofi adds the skill directories, such as `/home/user/.agents/skills/pdf-processing`, to the allowlist, and reads of files like `scripts/extract.py` proceed without a dialog.